# Questions about Claude Tag notices and who controls them

Claude Tag is Claude in Slack, called with `@Claude`. In these answers, "admin" means whoever manages your organization's Claude account at claude.ai, which is often a different person from your Slack administrator.

**Claude says my request is queued. Has it been lost?**
No. "Still waiting for available capacity — your request is queued and will start automatically. Replies in this thread are picked up automatically." means the session was created and needs capacity before it can run. It normally starts by itself within a few minutes. Organizations that run Claude's sessions on their own infrastructure wait until that infrastructure starts the session.

**Why does Claude privately turn me down in a channel we share with another company?**
That is a Slack Connect channel. A reply only you can see that starts "This is a shared Slack Connect channel, and here I only act on requests from people in the host organization with a connected Claude account" means the company that set Claude up there has limited it to that company's own members.

**Who caused "Claude is off in channels shared across your Slack workspaces"?**
An admin did. The notice can appear instead of an answer when an admin has turned Claude off for channels shared across workspaces inside your Slack Enterprise Grid.

**What do I do about "Claude can't work with you in this conversation: it couldn't confirm"?**
A notice that starts this way is visible only to you. Skip the usual shared-channel fixes, such as moving to a DM or an internal channel, and ask your admin to check the causes of that notice.